Teaching a class on startup origins, a business school lecturer wants an example of founders who chose their market by watching an everyday habit. You.com fits. According to Anthropic's customer story, Richard Socher and Bryan McCann recognized early in their careers that large language models (LLMs) could re-imagine online search, where billions of questions were being asked daily. McCann, You.com's CTO at the time, explained the reasoning: "We were looking at the search box as the starting place people go whenever they need something, want something, or want to do something. We saw a huge opportunity for impact if AI could better understand their search motivation." Their bet was on the intent behind a query, meaning why a person was searching in the first place.